A backend developer at a logistics firm wants her whole team to share a few tool servers in Claude Code. She wrote a `.mcp.json` file by hand and put each server name directly inside the outermost braces. When she later tries to add one more server, Claude Code stops with this message:

```
Can't add to .mcp.json: it lists servers at the top level
```

The trouble is the file's layout. MCP servers in `.mcp.json` belong under a key named `mcpServers`, which is how the project-scope format arranges them. She creates that key, moves every server entry beneath it so that none remains at the top level, saves the file, and then adds the new server to Claude Code again.